**Q: I'm new to signed tokens. What should I watch for with the time values when I generate a Zoom Meeting SDK signature?**

Two things, according to the Meeting SDK Signature Playbook in the Zoom plugin, a partner-built Claude plugin for Zoom integrations. Keep the signature's time fields, `iat` and `exp`, reasonable, and account for clock skew, meaning a clock that differs from the correct time. Server time matters here, and the playbook's rule is that signatures are generated server-side only. It gives no specific duration for "reasonable". It does connect timing to two common failures: an expired `exp` or `tokenExp` can produce "Invalid signature", and clock skew on the production server can explain an integration that works locally but not in production.